Debugging a tabletop campaign planner, a hobbyist developer requests `claude-opus-5-6` and finds a different model named in the very first streamed event. She suspects a typo in her settings.

Her request has server-side fallback turned on. This beta feature (header `server-side-fallback-2026-07-01`, available on the Claude API and Claude Models on Google Cloud (Anthropic managed)) retries a refused request on another model, called the fallback model, within one API call. The first event, `message_start`, can name either model. It already names the fallback model in two cases: the refusal happened before any output, or sticky routing applies.

Her code should therefore read the model from `message_start` and not assume the one she requested, then update it from `to.model` at any `fallback` block that follows.